A developer working for a community workshop organizer wants a running log of who comes and goes during an online class. The Linux Video SDK session-join example in the Zoom plugin (anthropics/knowledge-work-plugins on GitHub) shows the pattern in two callbacks, `onUserJoin` and `onUserLeave`. Each receives an `IZoomVideoSDKUserHelper*` and `userList`, an `IVideoSDKVector<IZoomVideoSDKUser*>*` holding the affected users, so one event can cover several people.

```cpp
void BotDelegate::onUserJoin(IZoomVideoSDKUserHelper* pUserHelper, 
                            IVideoSDKVector<IZoomVideoSDKUser*>* userList) {
    if (!userList) return;
    
    int count = userList->GetCount();
    printf("[EVENT] %d user(s) joined\n", count);
    
    for (int i = 0; i < count; i++) {
        IZoomVideoSDKUser* user = userList->GetItem(i);
        if (user) {
            printf("  User: %s\n", user->getUserName());
        }
    }
}
```

The method returns early on a null list, loops from 0 to `GetCount()`, fetches each user with `GetItem(i)`, null-checks it and reads `getUserName()`. `onUserLeave` is identical except that it prints "user(s) left".